**Q: Quick check: the legal hold endpoints in Zoom Team Chat all share one path prefix, correct?**

Correct. The Team Chat reference in the partner-built Zoom plugin for Claude (repository anthropics/knowledge-work-plugins) groups Zoom Team Chat API endpoints by tag, and the Legal Hold tag holds six operations, every one of them under `/chat/legalhold/matters`. Four of the six act on the legal hold matters themselves: listing, adding, updating and deleting them. The remaining two act on the files of a given matter, one listing them and the other downloading them. That reference mirrors the official Zoom API Hub OpenAPI document for Team Chat, with `https://api.zoom.us/v2` as the base URL.